An auction house's cataloging tool injects its full PDF-handling procedure into every request to `claude-opus-5-5`, even when a clerk only asks about a lot number. The developer wants the procedure to appear only when a PDF is involved.

An Agent Skill loads in stages, which solves this. With a custom `pdf-processing` Skill (not the pre-built `pdf` Skill), a request unfolds like so:

1. At startup, only the Skill's name and description are in the system prompt.
2. A clerk asks for a condition report's text to be extracted and summarized.
3. `claude-opus-5-5` runs `cat pdf-processing/SKILL.md` in bash, which brings the instructions into context.
4. It judges whether referenced files are needed, and skips `FORMS.md` because no form is being filled.
5. It finishes the task using those instructions.

On the Claude API, this requires the code execution tool and a `container.skills` entry.